**Our Compliance API transcript export covers several linked organizations. One of them, which has a customer-managed key, keeps returning the "Captured content" 503. Should I halt the whole job?**

Halt only that organization's transcript reads. When "Captured content is temporarily unavailable. Try again shortly." keeps recurring on the local session messages endpoint for an organization with a customer-managed encryption key, handle it as a persistent failure. Stop paging through that organization's transcripts, then look up the key's status in your key management service.

The rest of the job can carry on. Transcripts belonging to the other linked organizations aren't affected. Metadata for local sessions (sessions run on users' machines) is unaffected everywhere, including in the organization with the key problem.